Two measurements describe each end of a designed protein binder: how exposed it is to solvent and how close it sits to the target. Exposure is taken as the relative solvent-accessible surface area (SASA) of the three residues at either terminus. Closeness is the shortest distance between those residues and any target atom in the binder–target complex model. Computing both values is what the developability-checks reference of Binder Gauntlet, a skill in the anthropics/life-sciences GitHub repository, asks Claude to do when assessing termini.